**`"downloadable": false` on uploaded files**

`"downloadable": false` is the metadata value that the Files API gives every file a developer uploads, and it means a download attempt fails with a 400 "not downloadable" error. Downloads succeed for files that skills or the code execution tool created, and for files that an agent in a Managed Agents session wrote to `/mnt/session/outputs/`. In the Python SDK, a generated file is fetched like this:

```python
file_content = client.files.download(file_id)
file_content.write_to_file("downloaded_file.txt")
```